Before Claude Cowork can sweep unread messages from a tool and group them by topic, it has to be given a way into that tool. The user decides which tools to include, and the user also controls what permissions and access Claude gets. The setup step that does this is adding a connector, repeated for every tool that the message sweep should cover.